The Usage and Cost Analytics API, which is in beta and needs a beta header, can show how much usage reached Anthropic without a user profile ID on the Claude API and Claude Models on Google Cloud (Anthropic managed). Call its usage endpoint with `group_by[]=user_profile_id` and `limit=1000`, leave out `time_bucket_width`, and pick a short, recent range such as one day. Page through the full report. Then compare `requests` in the row whose `user_profile_id` is `null` with the total across all rows.